`invalid_request_error`, sent with status 400, has three triggers on the Compliance API's Security posture endpoint: the `anthropic-version` header is missing or invalid, the request includes a query parameter, or the Compliance API is not enabled for the parent organization. The error body matches the rest of the Compliance API, and `error.message` names what to fix. A well-formed call sends the version header and no query string:

```bash
curl --fail-with-body -sS \
  "https://api.anthropic.com/v1/compliance/organizations/91012d09-e48b-438e-a489-1bebfd8fa6f9/security_posture" \
  -H "x-api-key: $ANTHROPIC_COMPLIANCE_ACCESS_KEY" \
  -H "anthropic-version: 2026-10-21"
```